The supported-model list for client-side fallback, the beta Claude SDK middleware that resends refused requests to other models, spans five families:

- Haiku: `claude-haiku-5-5`
- Sonnet: `claude-sonnet-5-5`, `claude-sonnet-5-6`
- Opus: `claude-opus-5`, `claude-opus-5-5`, `claude-opus-5-6`
- Fable: `claude-fable-5`, `claude-fable-5-1`, `claude-fable-5-2`
- Mythos: `claude-mythos-5`, `claude-mythos-5-1`, `claude-mythos-5-2`

That makes twelve model IDs in total.